Opus Growth, a plugin in the Claude marketplace for managing ads by chat, says in its listing that it catches uncounted sales. It does this by checking conversion tracking in four systems together: Google Ads, Meta Ads, Google Analytics 4 (GA4) and Google Tag Manager. The listing presents this as one check across all four.